# Migration guide: from a blocking tool handler to an async one

This guide is for an existing tool loop on the Claude Messages API, here using `claude-fable-5-1`, in which one custom tool submits a job to a remote cluster and takes minutes.

**Before.** The handler waits for the job and then sends a single result. Until it does, the conversation is frozen. Claude Fable 5.1 can't see results from faster tools it requested alongside the job, and it can't respond to the user.

**After.** The exchange has five stages:

1. Claude requests the job in a `tool_use` block.
2. The application launches the job and promptly returns a `tool_result` block with `status: "running"`.
3. The conversation carries on.
4. When the job finishes, the application sends a second `tool_result` for that same call, containing the outcome.
5. Claude answers.

**Change the first reply.** Stage 2 is what makes the call async. The result in the `user` message right after the call has to be a running result, meaning it has `status: "running"`. A result without that status is final and ends the call.

**Add progress only if useful.** Further blocks with `status: "running"` are progress updates. However many are sent, the call counts as running until its final result appears in `messages`.

**Take on the bookkeeping.** The old handler could simply block. The new one starts the work without holding up its first reply, remembers which calls are unfinished, performs the waiting, and sends each outcome as it becomes ready. All four duties belong to the application.